# Self-test: Claude Tag API credential changes

These questions concern credentials, the secrets for outside services that a Claude Tag Bundle holds so that Claude can use those services from Slack. The Claude Tag API is in beta and serves Claude Enterprise organizations only.

**1. A `bearer` credential (a key or token sent in an HTTP header) needs two headers. Is this Python rotation complete?**

```python
client.beta.organization.claude_tag.bundles.credentials.update(
    "apc_01SvpyRQK3nN6eH9uhRA7n1q",
    bundle_id="capp_011CZkZjLP1cWxj5EtMmdgbq",
    auth={
        "type": "bearer",
        "headers": [{"name": "Authorization", "value": f"Bearer {secret}"}],
    },
)
```

No. The call is right for a credential that needs only `Authorization`, but a rotation has to supply every header that the credential needs, so the second one belongs in `headers` too.

**2. A script revokes the old key at the service the moment that update returns. What's wrong?**

It moves too early. Claude Tag picks up the new secret within about a minute, for in-progress work as well, so the revocation should follow a few minutes later.

**3. Can a new host be added without touching the secret?**

No. Some updates have to include the secret, and adding a host is one of them.

**4. A Go service deletes a credential. Which response field identifies what was deleted?**

It reads `BundleCredentialID`, the same name that C# uses. The field is `bundle_credential_id` in Python, `bundleCredentialId` in Java and `bundleCredentialID` in PHP.

**5. An organization stores its data outside the US. Can it automate credential rotation through this API?**

No. It counts among the organizations with restricted changes, which can't add or update credentials, and a rotation is an update.